**Got a 404 `not_found_error` for a model on Claude Models on Google Cloud (Anthropic managed). Does the model ID need some Google-style prefix or suffix?**

No special form exists. Claude Models on Google Cloud (Anthropic managed) uses the same model IDs as the Claude API, such as `claude-sonnet-5-6` or `claude-haiku-4-5-20251001`. If your ID is spelled correctly, check access: a request for a model that your Anthropic organization doesn't have access to returns a 404 `not_found_error`. The organization in question is the one created for your Google Cloud project, which is separate from any Anthropic organization your company already has.

Model lifecycle is shared as well. This offering follows the Claude API's deprecation schedule, so the Claude API's model deprecation dates are the ones to plan around.